# Runbook: ending Claude Tag's access to an AWS role early

Each time Claude Tag signs in to a connected IAM role, it receives temporary credentials lasting 1 hour. That is the AWS default; Claude asks for no other duration, and changing the role's maximum session duration doesn't alter it. During that time Claude has whatever the role's permissions policy grants, and that policy should be least-privilege. To end access before expiry, follow these steps in order.

1. **Block new sign-ins.** Edit the role's trust policy so that it no longer accepts Claude's tokens, or remove the connection. To remove it, open **Cloud roles** on the **Federated agent access** page, click **Remove** in the role's row, then click **Remove role**.
2. **Wait, then revoke.** Either change takes about a minute to apply. After that, use the role's **Revoke active sessions** option in IAM. Skipping step 1 defeats this step, because Claude signs in again and obtains new credentials.
3. **Verify in CloudTrail.** Give CloudTrail a few minutes to record new events. In the US East (N. Virginia) region or a multi-region trail, search for an `AssumeRoleWithWebIdentity` event on the role that succeeded after the revocation. If one turns up, confirm that step 1 really stopped new sign-ins and revoke the sessions again.
4. **Cover roles that this role can assume.** When the role can assume other roles and the connection allowed a Security Token Service (STS) host, revoke those roles' sessions as well. An allowed host of `*.amazonaws.com` counts as allowing STS.

Revoking a role's sessions affects everyone who uses that role, not only Claude.